**What the staircase walk buys on a cheap eval**

The staircase walk searches a grid of Claude model tiers and effort settings by testing only the cells along the quality-floor boundary. On an inexpensive eval, its main benefit is discipline that can be pre-registered, more than money saved. In one measured program, running the full grid cost about $20 all-in, which leaves few dollars for the shorter walk to save.